**Up or right? The fork a good start avoids**

Beginning a Claude cost search with the smallest tier at low effort seems thrifty until that run misses the quality floor. The searcher could raise the tier or raise the effort, and both must be tried to know which helps. Starting from the strongest new-generation tier that is cost-plausible, at low effort, removes the fork: passing sends the walk down a tier and failing sends it right to more effort. That position, the grid's top-left corner, is the staircase walk's entry cell.